Priya sells warehouse shelving to other businesses. She has a short list of people she wants to call, and she would rather ask for their details in a conversation than hunt across websites.

Lusha, a plugin listed in the Claude marketplace, is meant for finding and enriching B2B (business-to-business) contacts and companies. According to Lusha's listing, a user asks Claude for a contact, and Lusha returns the verified business email, the direct dial and the company details. It also returns buying signals, such as funding rounds or job changes, each with a date.

Priya adds the plugin with the "Add to Claude" button and then writes her request in plain language. Lusha's suggested example reads: "Find 20 VP of Engineering contacts at Series B companies in New York, and tell me who raised funding this quarter."